Archiving leaves a Claude Platform workspace's files and message batch results undeleted, and it removes your ability to download or delete them afterward. This matters when an end customer asks you to erase their data and their user profile is attached to the workspace, since the workspace must be archived before the profile can be deleted. Delete what you have to erase beforehand, and take out anything you still need. Archiving can't be undone.